# FAQ: Skills in Claude

**Do I need a paid plan to use skills?**
No. Skills, which extend Claude with specialized knowledge and workflows, work on Free, Pro, Max, Ultra, Team, and Enterprise plans, as long as code execution is enabled. Claude Code has skills too, and API users who use the code execution tool have them in beta.

**Do I have to build a skill before Claude can make a spreadsheet or PDF?**
No. Anthropic supplies built-in skills to all users, including ones for Excel spreadsheets, Word documents, PowerPoint presentations, and PDFs. When "Code execution and file creation" is on, Claude applies them automatically where they're relevant, with no explicit invocation from you.

**Why does my skills list have sections?**
On Team and Enterprise plans, Customize > Skills groups skills three ways. Personal skills are those you made or uploaded. Shared with you holds skills that colleagues shared directly, which remain off until you turn them on. Organization skills were published to the organization or provisioned by the owner, and you install them from the directory.

**I submitted a skill to my organization's library and it needs review. Am I locked out of it?**
No. On Team and Enterprise plans, your copy stays usable and editable while the submission waits, and you're free to withdraw it.

**How do I learn the result of the review?**
The skill displays one of three statuses: pending, changes requested (shown with the reviewer's note), or published. Approval also triggers an email to you.